Manual review of custom Skills stays necessary even after a Claude Enterprise organization adds an automated check in claude.ai and Claude Cowork. The automated check hunts for malicious behavior, such as instructions aimed at tampering with Claude's safeguards, code that executes in hidden ways, or your data being moved to an outside service. It is worth enabling wherever it is offered, alongside the review checklist. This check is called Skill content scanning.